**I thought a new Managed Agents session always sits idle until you send it something. Is a one-call start possible?**

Yes, with the optional `initial_events` array. Claude Managed Agents sends those events at creation and processes them in order, which merges the create and the first send into one call. In Python:

```python
session = client.beta.sessions.create(
    agent=AGENT_ID,
    environment_id=ENVIRONMENT_ID,
    initial_events=[
        {"type": "user.message", "content": [{"type": "text", "text": "Summarize the failing tests."}]},
    ],
)
```

A non-empty list creates the session directly in `running`, so check `status` on the create response, because no `idle` to `running` transition will occur. Only `user.message` and `user.define_outcome` events are accepted, up to 50. If any event fails validation, the whole request is rejected and no session is created.